**`"updates"` or `"summarized"` for an activity feed?**

*Our app prints the little notes the model writes between tool calls. On Claude Opus 4.8 we read them from `text` blocks. Which `thinking.display` value do I want on Claude Fable 5.2?*

Either value gets you the notes. Claude Opus 4.8 and Claude Opus 5 return that narration as `text` blocks, whereas Claude Fable 5.2 puts it in progress-update `thinking` blocks, at most one before each tool call. Setting `thinking.display` to `"updates"`, which is in beta, returns the progress updates as text and keeps reasoning hidden. With `"summarized"`, you receive both. After you choose, change the feed to render the non-empty `thinking` blocks that sit between `tool_use` blocks, because the narration no longer arrives as `text`.